**Estimating tokens for a request with several tools**

An agent on the Claude API that runs shell commands with the bash tool, edits files with the text editor tool, controls a desktop with the computer use tool, or calls the developer's custom tools pays token costs for each of them. None of those costs is folded into the webpage tooling. When such an agent also declares `browser_toolset_20260801`, the browser use tool's tokens and the other tools' tokens both count toward the request.